`web_search_requests` is the field, inside `usage.server_tool_use` in a Claude API response, that reports how many searches Claude's web search tool ran:

```json
{
  "usage": {
    "input_tokens": 105,
    "output_tokens": 6039,
    "cache_read_input_tokens": 7123,
    "cache_creation_input_tokens": 7345,
    "server_tool_use": {
      "web_search_requests": 1
    }
  }
}
```

Metering is per search. A single search counts as one use no matter how many results it returns, and a search that fails with an error is not billed. On the Claude API the rate is $10 USD per 1,000 searches, plus token costs.